If your own MCP server stopped loading in a Claude Code cloud session or on a self-hosted runner after version 2.1.285 (September 29, 2026), check what it is called. That release reserved one name there, along with near spellings like `widgets_`, and a server using it has to be given a different name. The reserved name is `widgets`.